**Q: TRES invoice matching in Claude Code: what happens when the transaction's dollar value doesn't equal the invoice amount?**

You get asked about fiat alignment, which means setting the transaction's fiat value to the invoice or bill amount. The `tres-invoice-bill-matching` skill in the TRES Finance plugin has Claude compare the sub-transaction's `fiatValue` with the invoice or bill's `origAmount`, with three outcomes. If `fiatValue` is null or 0, Claude says the transaction has no fiat value set and asks whether to align it to `origAmount` so the bill or invoice closes fully. If the two values differ, it asks: "Align tx fiat value from $X to $Y so the AP/AR closes fully? (y/n)". Neither question has a default answer, and an explicit yes is required. If the values match, the step is skipped.